**How the API key travels when fetching Message Batch results**

A request to `api.anthropic.com` for a Message Batch's `.jsonl` results needs a credential, and the Claude API's curl example supplies the API key as a bearer token. No request signing or cloud access token appears in that example, unlike the ones for Claude Platform on AWS and Google Cloud (Anthropic managed). The key goes into the `Authorization` header of the Retrieve Message Batch results call:

```bash
-H "Authorization: Bearer $ANTHROPIC_API_KEY"
```